**The `checkout` lifecycle hook**

`checkout` is a lifecycle hook of the Claude Code self-hosted runner that takes the place of the built-in clone and fetch. It runs for each repository every time the runner starts a session, and that includes a session that resumes or is requeued. It suits three jobs: cloning from a read-through mirror reached over HTTPS or SSH, seeding a working tree from an archive, and applying per-session git authentication. Lifecycle hooks are executable scripts in the runner's hooks directory, part of self-hosted environments (public beta on Team and Enterprise plans).